Quick OAuth Flow in the MCP inspector produces a test access token for the MCP connector (beta) of the Claude Messages API. With Node.js installed, start the inspector:

```bash
npx @modelcontextprotocol/inspector
```

Set **Transport type** in the left sidebar to **SSE** or **Streamable HTTP** and enter the Model Context Protocol (MCP) server's URL. Click **Open Auth Settings**, then **Quick OAuth Flow**, and authorize on the OAuth screen. Press **Continue** through **OAuth Flow Progress** until **Authentication complete** appears. The `access_token` value it shows goes into `authorization_token` in the MCP server configuration.